Priya maintains a freight-tracking backend in Go. Her team wants to replace its hand-built agent service with Anthropic's managed offering, but her editor finds no matching types in the client library, which has been pinned at version 1.30.0 since early April 2026.

The product she is looking for is Claude Managed Agents, and her pinned copy of the Anthropic Go SDK (anthropic-sdk-go) predates it. Version 1.33.0, released on 2026-04-08, added support for Claude Managed Agents, so she needs to move the pin to at least that release.

A colleague also wants to try the advisor tool. That arrived one day later: version 1.34.0 (2026-04-09) added it as a beta. Upgrading to 1.34.0 rather than 1.33.0 covers both requests, with the caveat that the advisor tool was beta in that release.